Self-hosted Claude Managed Agents is the form of Claude Managed Agents that runs on infrastructure you control. That infrastructure can be a cloud account or an on-premise data center. You host two things: the service, meaning the API, agent loop and storage, and the sandboxes where the agent's tools run. The model itself runs at Anthropic or at a provider that you choose. To get access, send a request to your Anthropic account team.